Harbor staff at a sailing club paste marine bulletins into a tool many times a day, and Claude Fable 5.2 returns wind and tide details in one fixed JSON shape. The volunteer who maintains it is sketching a caching layer of his own so the schema isn't reprocessed on every call.

He doesn't need to build one. With structured outputs on Claude Mythos Preview or a model numbered 5.5 or lower, the Claude API compiles the schema into a grammar and caches that grammar automatically. The cache lasts 24 hours from the last use, and requests that reuse the schema in that window are much faster than the first. His part is to keep sending the same schema structure, since a structural change invalidates the cache. If the tool sits idle beyond 24 hours, such as over a winter closure, expect the compilation delay again.